A call to `POST /v1/user_profiles` on the Claude API creates a user profile and is made one time per end customer, meaning each person or company that uses Claude through your product. The response contains the new profile and its ID, which begins with `uprof_`. That ID is opaque: nothing you supplied about the customer is held in it. From then on, you include the ID on each request made for that customer.